**I posted a message to my Managed Agents session and expected the agent's answer back, but I got my own text. Did something go wrong?**

Nothing failed. A successful (200) response from the beta Send Events endpoint of Claude Managed Agents (`POST /v1/sessions/{session_id}/events`) contains a `data` array of the events that were sent. For a `user.message`, it looks like this:

```json
{
  "data": [
    {
      "id": "sevt_011CZkZGPp1iBcp4kaQSihUm",
      "content": [
        {
          "text": "Where is my order #1234?",
          "type": "text"
        }
      ],
      "type": "user.message",
      "processed_at": "2026-03-15T10:00:00Z"
    }
  ]
}
```

Your `content` and `type` come back as you sent them, alongside an event `id` and a `processed_at` timestamp, neither of which was in the request body.